A Zoom Phone Smart Embed iframe can appear on the page and still deliver no events to the integration. Two things deserve inspection in that case: whether the init sequence is missing, and whether origin filtering is set up badly. That pairing of symptom and causes is an entry in step 7, the fast decision tree, of the Zoom Phone 5-Minute Preflight Runbook in the Zoom plugin of Anthropic's knowledge-work-plugins repository.